**What do Managed Agents tool events look like under the two fixed policies, always allow and always ask?**

Each of these policies has one pairing of fields on a Claude Managed Agents tool-use event such as `agent.tool_use`. The `evaluation` object names the policy, and the top-level `evaluated_permission` gives the outcome of the permission check.

- `evaluation: {"type": "always_allow"}` comes with `evaluated_permission: "allow"`. The resolved policy is `always_allow`, and the call ran.
- `evaluation: {"type": "always_ask"}` comes with `evaluated_permission: "ask"`. The resolved policy is `always_ask`, and the call is paused for your approval, which you answer with a `user.tool_confirmation` event.

Custom tools are the exception to "the call ran". On an `agent.custom_tool_use` event, `"allow"` means that your application is the one to run the call.